**`osascript -e 'id of app "AppName"'`**

`osascript -e 'id of app "AppName"'` looks up the bundle identifier of a macOS app, with `AppName` replaced by the app's name. For Claude Code voice dictation, it is useful when you need to reset the microphone permission of a terminal other than the built-in Terminal (`com.apple.Terminal`) or iTerm2 (`com.googlecode.iterm2`). Run the lookup, then put the result in place of `<bundle-id>`:

```
osascript -e 'id of app "AppName"'
tccutil reset Microphone <bundle-id>
```